**Moving from Claude Opus 5.5 to Opus 5.6 on Bedrock: is fallback credit still there?**

*We redeem credit tokens in our refusal retries and don't want to lose that.*

It's available, but the two models are listed under different Bedrock offerings. Fallback credit is the Messages API beta that discounts a retry on another model after a refusal. On Amazon Bedrock (bedrock-runtime), it's in beta for Claude Fable 5.2, Claude Opus 5.6, and Claude Sonnet 5.6. On Amazon Bedrock, it's in beta for Claude Fable 5.1, Claude Mythos 5.1, Claude Fable 5, Claude Opus 5.5, Claude Opus 5, and Claude Sonnet 5.5. So Claude Opus 5.6 has it through bedrock-runtime. On both, the token is bound to your caller identity, and `fallback-credit-2026-07-01` is an accepted beta header.